A government affairs attorney at a utility follows agency announcements for a living. Most of them are too minor to act on, a few require changes to internal policy, and some have a window for public comment that closes quickly. He wants help separating these and keeping the dates straight.

The Regulatory Legal plugin for Claude, from Anthropic's list of legal practice-area plugins, follows that sequence. It watches regulatory feeds and filters them by the user's materiality threshold, the level at which a change matters to the organization. It diffs new rules against the user's policy library, comparing one with the other, and tracks gaps and comment deadlines. It then drafts proposed policy updates for review. Those updates are proposals: running in Claude Cowork or the Microsoft 365 add-ins, the plugin keeps the attorney reviewing and approving before anything moves downstream.